If the meeting interface appears in an iOS app built on the Zoom Meeting SDK but the app fails to join, suspect the values being supplied. The role, the ZAK (a credential used for host start flows) or the password field may be wrong, or the meeting data may be invalid. This diagnosis is one branch of the fast decision tree in the Meeting SDK iOS 5-Minute Preflight Runbook, included in the partner-built Zoom plugin for Claude.